After an acquisition, Gabriel in IT moved forty engineers to the parent company's organization. Their laptops ignored the commands that the new organization set for Claude Code in the Enterprise Admin Console, and he planned to wait it out.

Computers can keep accepting the earlier organization's commands for up to 30 days. Gabriel can switch a computer sooner in either of two ways:

- Name the new organization in `forceLoginOrgUUID` in the computer's managed settings. On a computer that also runs Claude Desktop on the company's provider, put `"parentSettingsBehavior": "merge"` next to it.
- Delete `~/.claude/state/hybrid-organization-lock.json` in the developer's user account on that computer.

Either change applies the next time Claude Code starts, so engineers with an open session see the result after restarting it.